**Briefing: webhook-started self-hosted sandboxes for Claude Managed Agents**

Five variants in the `self-hosted-sandboxes` directory of Anthropic's claude-quickstarts repository start sessions from a webhook instead of a polling process.

**Flow.** Anthropic sends `session.status_run_started`. A handler deployed by the developer verifies it, drains the work queue of the self-hosted environment, and starts one sandbox per claimed session.

**Shared resources.** All five use one agent and one self-hosted environment, which `ant apply .` creates from `webhook-demo/`. It is a different environment from the one the poller demos use: an environment is one queue, so a poller and a webhook handler on it would compete for its sessions.

**The five variants.**

- `cloudflare-containers/` has a Cloudflare Worker start a Cloudflare Container per session, running `ant beta:worker run`. The environment key goes into the container, as in the `docker/` poller demo, so it is for use only when sessions trust each other.
- `cloudflare-worker/` has no container. A Durable Object runs the TypeScript `SessionToolRunner` over an in-memory filesystem with a stub `bash`, and it serves as the reference for passing your own tools to the runner.
- `daytona/` is a FastAPI app that starts a Daytona sandbox per session, running the Python SDK worker.
- `modal/` is a Modal app that starts a Modal Sandbox per session with the same Python SDK worker, and gives each session its own Volume at `/workspace`.
- `vercel/` uses a Vercel Function to start a Vercel Sandbox per session, running the TypeScript SDK worker.

Each variant's README is its own runbook: deploy, register the webhook, test.